Building an HTML/JS dashboard with Chart.js, filters and styling is what the `interactive-dashboard-builder` skill addresses. Pre-delivery QA, sanity checks and documentation standards belong to `data-validation`. Descriptive statistics, trend analysis, outlier detection and hypothesis testing are handled by `statistical-analysis`. Each of the three is a skill in Anthropic's Data Analyst plugin, published in anthropics/knowledge-work-plugins on GitHub.